**The TypeScript type for a permission mode notice**

Lena writes a desktop app in TypeScript on the Claude Agent SDK. She noticed a message that arrives when her agent stops having its commands screened automatically, and she wrote her own interface to describe it because she didn't know what the SDK calls it.

The TypeScript SDK already types that message as `SDKStatusMessage`. It is a `system` message with subtype `status`. When a session in auto mode (`auto`, the permission mode in which a classifier model reviews actions before they run) is switched to a model that auto mode doesn't support, the session changes to `default` mode, and this message carries `permissionMode` set to `"default"`.

Lena can drop her handmade interface and use `SDKStatusMessage` in the handler. The mode change that produces the message follows a model switch such as `setModel()` or `applyFlagSettings()`, and it requires Claude Code v2.1.299 or later.